The admin screen of a language-learning app has a dropdown for choosing which Claude model writes flashcards. The flashcards must arrive as schema-shaped JSON, so the developer wants an allowlist that hides models unable to do that.

The feature in question is structured outputs, which make Claude follow a JSON Schema. The allowlist can hold these model IDs:

- Fable: claude-fable-5-2, claude-fable-5-1, claude-fable-5
- Mythos: claude-mythos-5-2, claude-mythos-5-1, claude-mythos-5, claude-mythos-preview
- Opus: claude-opus-5-6, claude-opus-5-5, claude-opus-5, claude-opus-4-8, claude-opus-4-7, claude-opus-4-6, claude-opus-4-5-20251101
- Sonnet: claude-sonnet-5-6, claude-sonnet-5-5, claude-sonnet-5, claude-sonnet-4-6
- Haiku: claude-haiku-5-5, claude-haiku-4-5-20251001

Two IDs carry a date suffix, claude-opus-4-5-20251101 and claude-haiku-4-5-20251001. Being on the list doesn't make the models identical: some schema rules and limits differ on Claude 5.5 and earlier models, so the flashcard schema deserves a test against each dropdown option.